`response_inclusion` is a parameter of the Claude API's web search tool and web fetch tool. It drops consumed result blocks from the API response and is meant for agentic workflows. The parameter arrived on June 11, 2026 with two tool versions: `web_search_20260318` for web search and `web_fetch_20260318` for web fetch. Neither version requires a beta header.